**Artifact size in the Claude Compliance API: characters or bytes?**

Bytes. The `size_bytes` field of the `ArtifactRetrieveResponse` object is a number giving the size in bytes of the artifact content, measured with the content encoded as UTF-8.

Since `ArtifactRetrieveResponse` is the metadata returned by `GET /v1/compliance/apps/artifacts/{artifact_version_id}`, you can read the size of an artifact version without fetching its body from the `/content` endpoint. If you compare `size_bytes` with content you have downloaded, count the bytes of its UTF-8 encoding.